**An app's own `wait` tool doesn't meet the async requirement**

Picture an app that already defines a custom tool called `wait` and then starts sending `tool_result` blocks with `status: "running"` to the Claude Messages API. The custom tool isn't the wait tool that async results depend on. The developer first gives it another name, updates its earlier calls in `messages`, and then declares the real wait tool in `tools`. Until that is done, the API returns a 400 error: `a request with a running or late result needs an entry for the wait tool`.